**Reading a deployment log: a plugin create that failed and then collided**

This trace comes from a script that publishes a plugin through the Claude Plugins API. Each entry is followed by the reasoning behind the next step.

*09:14:02 Create a plugin: `500`, `x-should-retry: false`.*
A server error leaves the outcome open, as would a missing response or an error that might follow the script's own retry. The files may be stored, so the script must find out before moving on. The header does not block that: `false` only warns against repeating a request without a check.

*09:14:40 Create a plugin sent again.*
For this endpoint the resend is the check. Since a marketplace normally contains one plugin of a given name, a stored first attempt shows up as a name conflict.

*09:14:41 `409 plugin_name_taken`, `details.plugin_id` present.*
The conflict proves that the name is in use, and nothing about who took it.

*09:14:42 Plugin fetched. `created_by` is an `api_actor` with this key's `api_key_id`. `created_at` is 09:14:01.*
The timestamp is one second before the script's first attempt by its local clock. The script accepts it, because it allows for a difference between its clock and the server's. A plugin dated the previous day would have been rejected.

*09:14:43 Version named by `latest_version_id` fetched.*
Other jobs use this key, so the script also compares `release_notes`. For a plugin, the value to read is on the version that `latest_version_id` names. It matches this build.

*09:14:43 Continuing with the existing plugin.*